Binder-gauntlet, a skill in Anthropic's life-sciences repository for designing and checking de novo miniprotein binders, begins its honest-limits caveats on developability with this: "There is no validated computational developability gauntlet for de novo miniproteins; antibody flag sets (TAP, clinical-stage assay panels) are calibrated on IgGs and do not transfer." The dossier consequently presents developability values against reference proteins "for orientation, not as pass/fail."